# Questions from a tool author integrating with Claude Desktop `sshHostCommands`

These answers are for someone whose command-line tool creates remote machines and will be run by a Claude Desktop `sshHostCommands` entry, so that users can start Claude Code SSH sessions on those machines.

**What does Desktop expect from my command?**
It expects the host on standard output, no other text on that stream, and exit code 0. Print either one line or one JSON object. The line is `host` or `user@host`, in the same form as the `ssh_host` parameter of a `claude://code/new` SSH link.

**How do I report a port or a working folder?**
Use the JSON form, in which only `sshHost` is mandatory:

```json
{"sshHost": "dev@devbox-1234.example.com", "sshPort": 2222}
```

`sshPort` is a number. Including `startDirectory` overrides the folder that the entry's own `startDirectory` names.

**Our organization sets `sshHostAllowlist`. Which name must match?**
That key limits SSH sessions to approved hosts, and it needs a pattern covering the hostname of each machine you create. To find the hostname, run this on a user's computer with a host that your command printed, and read the `hostname` line:

```text
ssh -G <host>
```

On Claude Desktop versions earlier than v18.35363.0, the printed host, minus `user@`, needs a matching pattern as well.

**Our machines are short-lived. Can we turn off host key checking?**
Keep it on, and maintain a `known_hosts` file for these hosts. With `StrictHostKeyChecking` at `no` or `accept-new` and no record of the key, a reused host name can connect users to a different machine without any warning.